**Do I have to gather all the financials myself before Claude can draft an investment memo?**

No. The required setup for Claude's investment memo workflow is connectors, which give Claude access to financial data providers. With your data platforms connected, Claude builds the memo from current data, and you skip collecting metrics by hand from several sources.

To find the right tools, open your settings in Claude and browse the connector library, which includes tools from trusted financial partners. Two conditions apply. The workflow relies on capabilities available to Claude Enterprise customers, and a financial data connector may require that you already hold a subscription or license with the provider behind it.